The webinar page for "Building with Claude Code: Inside Notion's AI development workflow" states that Notion served as a design partner in Claude Code's early development. In that role, according to the page, Notion provided critical feedback that shaped the product. The design partnership is one of the key stories that the on-demand session on claude.com sets out to explore.